**What List Compliance Role Permissions reports**

List Compliance Role Permissions is the Claude Compliance API endpoint for the permissions currently granted to a role. It answers what the role can do now. Past role assignments and permission changes are audited elsewhere, in the Activity Feed, by querying role-based access control (RBAC) activity types. Two examples of those types are `rbac_role_assigned` and `rbac_role_permission_added`.